**Skipping your own uploads when fetching results (Python)**

A document that you uploaded can show up among a session's files on a self-hosted Claude Managed Agents server, yet the preview Files API doesn't let clients download an upload. A download routine therefore has to filter the list first. In the Python SDK, each listed file has a `downloadable` attribute for that purpose:

```python
betas = ["managed-agents-2026-04-01", "self-hosted-files-2026-12-09"]

outputs = [
    file
    for file in client.beta.files.list(scope_id=session_id, betas=betas)
    if file.downloadable
]
```